While provisioning servers for a travel-booking agent, a careful operations engineer added a setup step that makes `/mnt/memory/user-preferences/` in advance. Now every session that uses the travelers' saved preferences fails to get going on those machines.

The pre-made folder is the cause. On a Claude Managed Agents self-hosted host, the SDK worker `EnvironmentWorker` (Python, TypeScript or Go) manages the directory for each memory store. It creates the directory as the session starts and removes it when the session ends. If anything already exists at that path, the worker refuses the work item, the queued unit of work for that session.

The engineer should delete the folder and drop that provisioning step. Only the parent is prepared by hand:

```bash
sudo mkdir -p /mnt/memory && sudo chown "$USER" /mnt/memory
```